**`DefaultAzureCredential` with Claude API federation on AKS**

`DefaultAzureCredential`, from the Azure Identity client library, can obtain the Microsoft Entra token that an Azure Kubernetes Service (AKS) pod needs for Workload Identity Federation with the Claude API. Request the scope `api://<APP_ID>/.default`, where `<APP_ID>` is the client ID of the Claude API audience app registration, and supply the token through the Anthropic SDK's identity token option (`identity_token_provider` in Python). The library reads `AZURE_FEDERATED_TOKEN_FILE`, `AZURE_CLIENT_ID` and `AZURE_TENANT_ID` from the environment and performs the Entra exchange itself.